**From a missing token to a finished tunnel repair**

Imagine that setup must add its certificate authority (CA) to a Claude Enterprise MCP tunnel, yet holds no valid token for the job. Simply repeating the run is not the fix here; the procedure that fits is to run setup with a new token. Passing setup leaves one more task. An interrupted install or procedure gets completed, and if there was none, you check whether "Switch to a CA that setup added" applies.